The decision on a price rests with the operator, the staff member using the merchant agent in Anthropic's commerce-agents repository, and the preview is what they decide from. What reaches them is small: one staged change awaiting approval, its preview, and a handful of figures that came back from the tools. The pricing-promotions skill opens with this definition: "A price proposal is a few figures the tools returned, one staged change, and its preview."